**Q: Okay, maybe a silly question, but if I let the Zoom Meeting SDK for Windows render the video in my custom UI, what's actually left for me to decide?**

Quite a lot. The partner-built Zoom plugin's Meeting SDK (Windows) skill, in the anthropics/knowledge-work-plugins repository, splits the duties for the SDK-rendered approach (`ICustomizedVideoContainer`) in two. You handle creating, sizing and positioning the window; choosing which participants appear and where, using `SetPos`; picking an active speaker or gallery layout; adding your own buttons and toolbar; and setting the background color with `SetBkColor`. The SDK keeps the pixel work: decoding and rendering the video, running the D3D (Direct3D) pipeline, timing frames, and scaling video quality and resolution.